Repeating a point about typographic principles, spatial relationships or color theory is something Claude is told to avoid when writing a design philosophy (the aesthetic movement that guides an artwork), with one exception: when it is adding new depth. The default is a single mention for each design aspect. Anthropic's canvas-design skill, in the anthropics/skills GitHub repository, labels this guideline "Avoid redundancy".